A booking server that Arjun Desai built on the Model Context Protocol (MCP) pauses mid-call to ask which date the traveler prefers. On protocol version 2025-11-25, it pushed that question down the open Server-Sent Events (SSE) stream as its own JSON-RPC request. He is upgrading to revision 2026-07-28.

Streamable HTTP no longer allows that pattern. In 2026-07-28 the server MUST NOT send independent JSON-RPC requests on the stream, a change from versions `2025-03-26` through `2025-11-25`, where servers could. Server-to-client interactions (sampling, elicitation, list-roots) now use Multi Round-Trip Requests (MRTR, SEP-2322). The server returns an `InputRequiredResult` containing `inputRequests`, and the client retries the original request with matching `inputResponses`:

```
Client: POST tools/call (id: 1)
Server: InputRequiredResult (inputRequests: elicitation/create)
Client: POST tools/call (id: 2), original params + inputResponses
Server: Final result
```